**Checking feature support before choosing a Claude model**

Whether a model accepts PDF or image content blocks can be read from `GET /v1/models` in the Claude Models API, under `pdf_input` and `image_input`. Batch API support appears under `batch`, citation generation under `citations`, and structured output, JSON mode and strict tool schemas under `structured_outputs`. The answer in each case is a boolean named `supported`. Every known capability always has its key, so the boolean is the thing to test. These entries sit inside each model's `capabilities` object, which can itself be null.